Some tool calls in a Claude Code turn are run by the API itself, namely the advisor's. A mod author who wants to see those calls, including each one's id, name, input, start and end, can read them from the result of the `turn.step` hook. Version 2.1.290 of Claude Code made this possible by adding them to that result under the name `serverToolUses`.